Built-in tools and your own tools do not need separate arguments in Claude Managed Agents. A code reviewer can hold both in one `tools` list: a dict of type `agent_toolset_20260401` for the built-in set and a dict of type `custom` for each tool you define. Add a name, a model and the role as a system prompt, and pass it all to `client.beta.agents.create`. In this Python sketch, `builtin_toolset` and `run_tests_tool` stand for those two dicts:

```python
agent = client.beta.agents.create(
    name="Code Reviewer",
    model="claude-opus-5-6",
    system="You are a senior code reviewer.",
    tools=[builtin_toolset, run_tests_tool],
)
```